Automatic blocking and human review can exist side by side in a moderation system built on the Claude API. A query judged highly risky might be stopped with no person involved, and an account whose medium-risk queries keep adding up might go to a human reviewer. Tuning aggressiveness this way depends on dropping the binary view of moderation and defining multiple categories that represent risk levels.